A developer at a bike-rental startup gets into the Claude Console through her AWS sign-in. She needs to connect the company's cloud account to Anthropic and is looking for the way into the place where that happens.

That place is the Verification Portal, and the usual entry is signing in at portal.anthropic.com. Her route is different. People who sign in to the Claude Console through AWS or Google Cloud go to the Console's Grants or Programs page and click Open Verification Portal there.

A friend at another startup has a different obstacle: his company has no Anthropic organization at all. He can create a free account in the portal and select Company or organization. Once inside, each of them can confirm the current organization by the name at the bottom of the portal's sidebar.